**When to send the next request after a `wait` call**

Three events can prompt a developer's next request to the Claude beta Messages API after the model asks to wait. A pending tool result becomes ready, any `timeout_seconds` given in the input of the `wait` call runs out, or the developer's `max_wait_seconds` elapses. The developer watches for these events because the API itself does no waiting. This rule governs the wait tool, whose type is `BetaWaitTool20261101`.